# Code review: pruning a Claude Code `~/.claude.json`

A developer running Claude Code v2.1.348 asked for a review of these entries in `~/.claude.json`, the global config file:

```json
{
  "permissionExplainerEnabled": false,
  "teammateDefaultModel": "sonnet",
  "prStatusFooterEnabled": true,
  "showNotificationPreviews": false
}
```

**`permissionExplainerEnabled`: delete.** Through v2.1.256, pressing `Ctrl+E` on a Bash or PowerShell permission prompt displayed a model-generated explanation of the command, and `false` disabled that shortcut (the default was `true`). Version 2.1.257 removed both the explanation and the key, so this line does nothing now.

**`teammateDefaultModel`: delete.** The intent was to have agent team teammates use `"sonnet"` whenever the prompt named no model for them. That worked through v2.1.233, when the key accepted an alias, a full model ID, or `null` to follow the lead's model, and was unset by default. It was removed in v2.1.234 along with the **Default teammate model** row in `/config`, and it no longer has any effect.

**`prStatusFooterEnabled`: optional.** This Boolean displays a prompt footer badge for the current branch's open pull request or merge request, with a colored underline for status. Since `true` is the default, the line can go. The `/config` row is **Show PR status footer**.

**`showNotificationPreviews`: keep.** It requires v2.1.348 or later, which this installation meets. Under the default `true`, a desktop notification from the terminal can include the session's name and the start of Claude's reply or question (previews are rolling out gradually). With `false`, the text is generic, such as `Claude is waiting for your input`.

Suggested result:

```json
{
  "showNotificationPreviews": false
}
```